Wanting to leave a reminder for teammates, a build engineer adds a key of his own invention to the JSON file that describes his packaged MCP server. The file then fails validation, and he would like his editor to catch such mistakes as he types.

The file is an MCPB manifest. MCPB bundles a local MCP server with its runtime, and version 0.4 of its manifest schema uses `additionalProperties: false`. That setting means unknown keys are rejected, so only fields the schema defines may appear. He has to remove the extra key.

For editor validation, the manifest reference in the `build-mcpb` skill (from Anthropic's `mcp-server-dev` plugin) says to add a `"$schema"` entry to the manifest:

```json
"$schema": "https://raw.githubusercontent.com/anthropics/mcpb/main/schemas/mcpb-manifest-v0.4.schema.json"
```